A developer who builds on customer OAuth tokens for the Claude API should expect that an endpoint, a parameter or a behavior that works today can be different later, and that a production deployment might not be a suitable use yet. The reason is the release status: Linked billing belongs to Claude Platform OAuth, which Anthropic offers as prerelease software under the label Beta Service. Its use falls under the Service Specific Terms and the developer's agreement with Anthropic, for example the Commercial Terms of Service.